Site supervisors use a construction-inspection agent on the Claude API to check work against a project's specifications. Their typed questions are brief, yet input dominates the bill, and the developer cannot tell which bulk is responsible.

A cost profile built from the request code looks for bulky content at three entry points:

- **Reference material.** Is documentation or a manual inlined into every request? Here, that would be the full specification binder.
- **Media.** Do images, PDFs or large files enter the context at full size? Phone photos and scanned drawings are the suspects.
- **Loop.** How many turns deep does the agent loop go, and do bulky tool results accumulate across those turns? Each lookup of a materials list may stay in context afterward.

All three are structural facts about the requests, which usage reports cannot show. The developer finds them by reading the code that assembles each call.